**We're adding a toggle that lets Claude launch multiagent workflows automatically for the rest of a session. How do we convey that permission?**

Use mid-conversation system messages in the Claude Messages API, which are `role: "system"` entries appended to `messages` on a supported model such as `claude-opus-5-6`. A session-level mode can use one to grant standing consent to an expensive capability, and automatic multiagent launches are an example.

The pattern has three parts. Send a system message granting the consent when the mode is switched on. Follow with a short refresher every several turns. When the mode is turned off, send an exit notice. Each is added at the end of the history, so you keep operator-level priority without editing the top-level `system` field and missing the prompt cache.